`review-cases/`, `review-summaries/`, `review-notices/` and `review-responses/` are the four prefixes that hold review files in a customer-held Amazon S3 bucket for Enterprise Frontier Safeguards (EFS) on Claude Platform. Anthropic's review role writes, reads and lists objects under `review-cases/`. It writes under `review-summaries/` and `review-notices/` but holds no `s3:GetObject` permission for either. The last prefix, `review-responses/`, contains the customer's responses, and the role may read and list them while having no permission to write, change or delete them.